**When the Claude app's permission list has changed**

An earlier approval of the Claude Slack app does not cover permissions that the app began requesting afterward, so Slack asks for a new approval of those additions. Each added permission is shown on the consent screen for review, and approving affects nothing beyond the Claude app that the workspace already has installed. Admins setting up Claude Tag see this state described by Slack as **Unapproved permissions requested**.